**What's the command to pull the newest plugin listings for my Claude Code marketplaces? One at a time, or all together?**

Either works, from your shell:

```bash
claude plugin marketplace update [name] [options]
```

Give it a name and Claude Code refreshes that single marketplace from its source, picking up new plugins and new versions. Run it with no name and every marketplace gets refreshed. The named form reports `Successfully updated marketplace: your-marketplace`, while the unnamed form gives a total, for example `Successfully updated 2 marketplaces`. In a terminal those lines omit `Successfully`; the word stays when stdout or stderr isn't a terminal.